**After I delete a Code Artifact with the Claude Compliance API, what should my code check in the response to confirm it went through and which Artifact it hit?**

Check two fields. A successful `DELETE /v1/compliance/apps/code/artifacts/{artifact_id}` returns an object whose `type` is the constant string `"code_artifact_deleted"`, which confirms the deletion, and whose `code_artifact_id` is a string holding the ID of the Artifact that was deleted. Comparing `code_artifact_id` with the ID you sent tells you which Artifact was affected.

The object also carries `id`, which is deprecated and has the same value. Keep in mind that the 200 response means deletion is initiated; content removal completes asynchronously.